# A Claude feature that needs storage to function

Submitting requests now and collecting Claude's answers later only works with asynchronous storage in between. On Claude Platform, batch processing requires that storage and carries 29-day retention. Zero data retention, abbreviated ZDR, is therefore unavailable for it, and a developer checking which features qualify for ZDR will find the Message Batches API listed as not eligible.